Checking parameters and headers explains most Compliance API 400s, as does confirming that the API is enabled for the organization. One case passes all the parameter checks and still fails. It happens when a client asks the local session messages endpoint for a page of a very large session; a local session runs on a user's machine, and a remote one runs in the cloud. Its code is `transcript_page_read_limit_exceeded`, the same request should not be repeated, and the error is called "transcript page too large."